A solo founder runs a trivia-night question generator and treats the spend limit he set on his Claude organization as an emergency brake for all traffic. Pub chains now pay for their own usage, and he expects the brake to stop their requests too.

It won't. Under Linked billing, a beta feature of Claude Platform OAuth that charges a customer's own Claude organization, the spend limits that an app operator sets for its organization and its workspaces don't apply to requests billed to a customer. Three controls do apply:

- the monthly spend cap that the customer sets for the app
- the monthly spend limit of the customer's organization
- the monthly spend cap of the operator's usage tier

A pub chain that wants a ceiling can set a spend cap for his app, for example on Claude's approval page when it links.